**I'm new to GA4 and worried I'll report a conversion rate that's overstated. I believe the Automations.app plugin has a skill that reviews these rates, denominators included. Is that correct?**

That's correct. GA4 Skills by Automations.app, a plugin on the Claude marketplace, includes ga4-key-event-rate-contract, which reviews key-event rate calculations in Google Analytics 4 (GA4). The review takes in named key-event metrics, repeat events and denominators, the denominator being the figure that a count is divided by to produce a rate. It also covers compatible funnel and conversion reporting. Your specific worry is addressed in the listing's description, which says the skill does this work "without overclaiming conversion rates."